At a language school, an instructor wants to note when students come and go during online lessons, and to learn when the video of a class is ready to share. The school's developer looks for Zoom notifications that match those moments.

According to the meeting-lifecycle example in the partner-built Zoom plugin (anthropics/knowledge-work-plugins), three webhook events apply. Webhook events are real-time notifications that a server receives. The event `meeting.participant_joined` fires when a participant joins, and `meeting.participant_left` fires when a participant leaves. The event `recording.completed` fires when a cloud recording finishes processing.

That last event is separate from `meeting.ended`, which fires when the meeting ends. The developer should therefore use `recording.completed` as the cue that the video is ready, and the two participant events for arrivals and departures.